**File types Claude for Google Workspace supports**

Claude for Google Workspace (beta) works only in Google Docs, Google Sheets, and Google Slides files. Word, Excel, and PowerPoint files are excluded because Google doesn't support extensions in them, even when they are opened in Docs, Sheets, or Slides. To use Claude on such a file, convert it with File > Save as Google Docs, Save as Google Sheets, or Save as Google Slides, and then open Claude in the new file.